Sometimes a change to a Claude-powered app does what was predicted, such as reducing tool calls, yet costs the same as the incumbent configuration. Sometimes the reverse happens: cost drops, but not through the predicted route. An eval-driven cost-reduction search adopts neither. The first is an edit that didn't bite, called a cost tie with the right mechanism. The second is a cost win with the wrong mechanism, and both fall to the pre-registered adoption gates.